**Q: I baked the `configLibrary/` folder into our disk image, and now Claude Desktop says "Claude can’t read your saved key" on the new machines. What went wrong?**

Copying files from `configLibrary/` is not a way to set up another device or user account for Claude Desktop on 3P (third-party inference), whether through a disk image, a setup script, or a profile template. Where the app can use the device's secure storage, the API key in those files is encrypted for the OS user account that saved it.

On another device or account, the app shows the banner **Claude can’t read your saved key** and starts no sessions until the user enters the key and restarts the app. For new machines, distribute an artifact from the configuration window's **Export** menu instead.